**Q: My understanding is that the verifiers in math-olympiad can't see the solver's reasoning and can't see what the other verifiers decided either. Is that right?**

Yes, both parts are right. The math-olympiad skill in Anthropic's claude-plugins-official repository calls this "dual context isolation." Each verifier, an agent that attacks a proposed proof, is kept blind to two things. The first is the solver's thinking trace, which the skill says biases a verifier toward agreement. The second is the verdicts of other verifiers, withheld because the skill holds that social proof also biases. The skill sums up the arrangement in one sentence: "Each verifier thinks it's first." What a verifier does receive is a fresh context and the cleaned proof only.